`cache_control`, when a proxy adds it to model calls, can make those calls fail on the new release of self-hosted Claude Managed Agents. The case applies to upgrades from 0.16.0 or earlier where the server's traffic to the inference provider passes through such a proxy. The remedy is on the proxy: turn off the behavior that inserts `cache_control` into model calls. Include this check when reviewing outbound traffic from your server as part of the upgrade.